**`order_by` on Get Plugin Usage**

`order_by` sets the sort field for `GET /v1/organizations/analytics/plugins` (Claude API, beta). It accepts `plugin_name`, which is the default, plus `distinct_user_count`, `install_count` and `invocation_count`. Any other value returns 400. One combination also fails with 400: if the request has `group_by[]` or a filter on `product`, `rbac_group_id` or `user_id`, then sending `plugin_name` as `order_by`, or sending `order` without `order_by`, is rejected.

```
GET /v1/organizations/analytics/plugins?order_by=invocation_count
```